Every question typed into a bank's Go-powered glossary widget gets the same sentence about tone pasted in front of it before going to Claude. The standing instruction is now tangled up with the visitor's words.

A system prompt is the place for instructions that stand apart from the conversation's messages. In the Anthropic Go SDK it is set through the `System` field of `anthropic.MessageNewParams`. The field takes a slice of text blocks, `[]anthropic.TextBlockParam`, so even one sentence is wrapped in a block:

```go
message, err := client.Messages.New(context.TODO(), anthropic.MessageNewParams{
	Model:     anthropic.ModelClaudeOpus5_6,
	MaxTokens: 1024,
	System: []anthropic.TextBlockParam{
		{Text: "Be very serious at all times."},
	},
	Messages: messages,
})
if err != nil {
	panic(err)
}
```

Here `messages` is the `[]anthropic.MessageParam` slice of conversation turns, which can now carry the visitor's question alone.